A 429 error with a `retry-after` header on a Claude API request sent with `speed: "fast"` can come from a different limit than the standard rate limits. Requests at that speed are counted against a dedicated set of limits, on every model that offers the speed. Those are the fast mode rate limits, and exceeding one produces that 429 response.